**Q: Here's my situation. I'm walking Claude models and effort levels on my eval to find the cheapest setup. The bigger model failed, then passed one effort level up. Is the smaller model finished, or could it still win?**

It could still win. After a fail followed by a pass on tier k, the passing cell is your incumbent, with cost c*. Cells on tier k-1, the next smaller model, remain eligible for a probe as long as their projected cost is below c*. These are called overlap probes, and they compare a smaller model working hard with a smarter model barely trying. Nowhere else does the walk branch. Any tier k-1 cell projected at or above c* stays unprobed.